**I assumed the Product Management plugin for Claude was purely about writing documents like specs and updates, with nothing for metrics. True?**

That assumption is mistaken. The Product Management plugin in the Claude marketplace includes the `/metrics-review` command, which reviews product metrics. Tracking product metrics is listed as one of the six parts of the product management workflow that the plugin covers, next to writing feature specs, managing roadmaps, communicating with stakeholders, synthesizing user research, and analyzing competitors. Metrics also appear elsewhere in the plugin: the product requirements documents generated by `/write-spec` include success metrics, and analytics platforms are among the tools that the listing suggests connecting via MCP.